The login page of a scuba-diving logbook sits on an underwater photo. A developer stepping through it with the Tab key sees two bands appear around the AI sign-in control and wonders whether a stray site style is stacking a second highlight on top.

Both bands are part of the design of the Claude button, which belongs to Claude Platform OAuth, a prerelease Beta Service that might not suit production use. One rule draws them:

```css
.claude-button:focus-visible {
  outline: 2px solid var(--claude-button-text);
  outline-offset: 2px;
  box-shadow: 0 0 0 2px var(--claude-button-fill);
}
```

The outer band is a 2-pixel outline in the button's text color, set 2 pixels out from the button. The inner band is a 2-pixel ring in the fill color, drawn with `box-shadow`. On the light button that means a `#141413` outline and a `#FFFFFF` ring. The focus outline keeps its size when the button is resized.